Ingrid, a cloud administrator, was about to withdraw access to the model that her developers' Claude Code sessions use by default on Bedrock. The last time she did this, sessions failed and her inbox filled up.

Claude Code 2.1.285 (September 29, 2026) improved this for Bedrock and Vertex AI. When an admin removes access to the default model, sessions switch to an older available model of the same tier instead of failing, and session titles and summaries fall back with it. Ingrid should confirm that developers run 2.1.285 or later, using `claude --version`, and that an older model of that tier stays available.

The same release changed Bedrock and Vertex start-up model checks. Models the account cannot use were remembered for up to a day, where earlier versions re-checked them on every launch.